**Q: The tips beside the spinner in Claude Code distract me. Can I turn them off? And is there a way to see which model wrote a given reply?**

Claude Code 1.0.112 addressed both. It added the `spinnerTipsEnabled` setting for disabling spinner tips. It also made transcript mode show the model used to generate each assistant message. In 1.0.112 transcript mode was on Ctrl+R, and version 1.0.113 moved that toggle to Ctrl+O.

For people who write hooks, 1.0.112 added `systemMessage` support for SessionEnd hooks, a hook type that had been introduced in version 1.0.85.